Effort is a Claude API setting with named levels such as `low`, `medium`, and `high`, and each model has its own default. Claude Sonnet 5.5 falls back to `high` when a request names no level. Claude Sonnet 5.6 falls back to `medium`, one step lower. The newer model offers the best combination of speed and intelligence for well-scoped coding, agent, and enterprise workloads. A developer who wants to remain at `high` after upgrading has to set that level explicitly.